`inferenceVertexOAuthScopes`, shown as "Google OAuth scopes" in Claude Desktop on 3P, overrides the scopes used for the app's Google OAuth sign-in. It is a string key, available since version 1.2581.0, and its value lists the scopes separated by spaces. Without an override, the default uses claude.api, or cloud-platform when the app runs on Vertex AI.